**`/status` for checking a Microsoft Foundry setup**

`/status`, run inside Claude Code, verifies a Microsoft Foundry configuration. Its API provider line shows `Microsoft Foundry`, together with the resource name or base URL that you configured. Those values come from `ANTHROPIC_FOUNDRY_RESOURCE` (the resource name alone, such as `my-resource`) or `ANTHROPIC_FOUNDRY_BASE_URL` (the full base URL). Type the command in a running session:

```
/status
```